**`client.files.list()` as a Python iterable**

`client.files.list()` can be used directly in a `for` loop to go through all files in the Claude Files API. Each item that the Anthropic Python SDK yields exposes `filename` and `created_at`. Its companion, `client.files.delete(file_id=file_id)`, removes the file with the given ID. Both are useful for managing documents that Agent Skills generate.

```python
for file in client.files.list():
    print(f"{file.filename} - {file.created_at}")

client.files.delete(file_id=file_id)
```